**`error.details.error_code`: diagnosing a rejected attach**

`error.details.error_code` identifies why the Admin API rejected a request to attach a customer-owned bucket to a workspace under Enterprise Frontier Safeguards (EFS, in beta). Documented values include `human_review_on_with_external_storage`, `approval_required`, `workspace_policy_violation`, and `transcripts_storage_required`. A request that fails with one of the documented attach codes changes nothing, with one exception: its `message` may list changes that were saved, so read the `message` along with the code.